**Reading a tool's name and arguments from a Claude Code mod**

To find out which shell command Claude wants to run, or which file it wants to edit, a JavaScript mod for Claude Code reads the event object `e` passed to its `tool.call` hook. The arguments sit on the event itself, so the Bash command is `e.command` and the path for Edit and Write is `e.file_path`. The name of the tool is `e.tool`. When the hook is satisfied and wants the permission check and then the tool to run, it calls `next(e)`.

```javascript
on('tool.call', { tool: ['Edit', 'Write'] }, async ($, e, next) => {
  $.ui.log(e.tool + ' wants to change ' + e.file_path)
  return next(e)
})
```